An adviser advertising results taken out of a larger portfolio has to supply, or offer to supply, the total portfolio's results; that is the check for extracted performance. Covering all related portfolios, unless the carve-out criteria are met, is the check for related performance. Sufficiently similar personnel and accounts, along with disclosures, make up the check for predecessor performance. All three sit among the performance advertising items of the SEC compliance checklist in Anthropic's Claude for Financial Advisors plugin, which states the rules as of July 2026.